`model` belongs to each agent's own config in a Claude Managed Agents (beta) multiagent team, and every thread runs on the model of the agent it was spawned from. An engineering team can put `claude-opus-5-6` on the lead and `claude-sonnet-5-6` on both the concurrency reviewer and the test writer. These Python SDK calls are abbreviated to show the argument:

```python
reviewer = client.beta.agents.create(name="Concurrency reviewer", model="claude-sonnet-5-6", ...)
test_writer = client.beta.agents.create(name="Test writer", model="claude-sonnet-5-6", ...)
lead = client.beta.agents.create(name="Engineering lead", model="claude-opus-5-6", ...)
```